**A MessageDisplay hook that strips markdown in Claude Code (macOS/Linux)**

A MessageDisplay command hook can turn Claude Code's displayed responses into plain text. Register it in your settings file:

```json
{"hooks": {"MessageDisplay": [{"hooks": [{"type": "command", "command": "${CLAUDE_PROJECT_DIR}/.claude/hooks/plain-display.sh", "args": []}]}]}}
```

Save the Bash script at `.claude/hooks/plain-display.sh` and make it executable with `chmod +x`:

```bash
#!/bin/bash
jq '{hookSpecificOutput: {hookEventName: "MessageDisplay", displayContent: (.delta | gsub("\\*\\*"; "") | gsub("`"; ""))}}'
```

The script reads each batch from stdin, deletes bold markers and inline code backticks from `delta`, and returns the text as `displayContent`. A batch that contains no markdown comes through unchanged.